Keeping the cached prefix intact while a session's behavior changes is possible on the Claude API when the top-level `system` field stays the same throughout. An orchestration mode, which toggles whether the model fans work out to parallel subagents by default, takes this route: each change is announced in a system message added partway through the conversation. This feature is the mid-conversation system message, and both the model and the platform must support it.